`/rewind` in Claude Code cuts the most recent turns off the end of a conversation. Everything before the cut is unchanged and still in the prompt cache, so rewinding costs nothing. Lydia Hallie's article "Maximizing the value of your Claude Code sessions" recommends it over `/compact` when the last few turns went somewhere the user does not want to keep: rewind to just before them. Compacting, by contrast, rewrites the whole conversation and so always costs something.